**Q: Our design lead says every chart from Anthropic's initiating-coverage skill has to be 300 DPI and carry a citation at the bottom. Is she right, and is there anything else?**

She is right on both points. The initiating-coverage skill, in the equity-research plugin of Anthropic's financial-services repository, requires consistent formatting across all charts in Task 4 (Chart Generation). Its list has five items:

- 300 DPI resolution
- A professional color scheme
- Clear labels, legends and titles
- Figure numbers, for example "Figure 5 - Company Timeline"
- Source citations at the bottom

The skill's sample code for the valuation football field follows these rules. It sets the title "Figure 32 - Valuation Football Field", saves with `dpi=300`, and adds its citation line like this:

```python
fig.text(0.12, 0.02, 'Source: [Firm] estimates',
         fontsize=9, style='italic', color='gray')
```